**So participants can quit whenever they like, but investigators are supposed to keep dropouts low? Is that really what the NIH/FDA template in the clinical-trial-protocol skill says?**

Yes, Section 7.2 of the NIH/FDA clinical trial protocol template holds both positions. It has authors note that participants may withdraw voluntarily from the study, or discontinue the study intervention, at any time. It then says investigators should seek to minimize participant discontinuation/withdrawal from the study. One exception is attached to that aim: discontinuation or withdrawal for safety reasons. The example text puts the participant's side plainly: "Participants are free to withdraw from participation in the study at any time upon request."